**Q: Can I reuse my everyday Claude account to verify connector sign-up from our public listing?**

Only if it looks like a new user. Use a Free, Pro, Max, or Ultra account that has neither your connector nor an account in your product, in a browser logged out of your product. Add the connector from the listing, click **Continue with Claude** (a beta feature), and complete the connection. Expect the same pages that you saw on the connector's test page on claude.ai.

Should the test fail, ask Anthropic support to turn off the dialog box while you fix the cause; that takes about 2 hours. To run it again as a new user, remove the connector from Claude, delete the test account in your product, and log out.